A language-learning startup is adding five people to its Claude Console organization: a content writer who only tries prompts, an engineer who codes in the terminal, a backend developer who issues keys, an accountant, and the CTO. The founder was about to make everyone an administrator to save time.

Claude Console organizations have five organization roles, and each hire matches one:

| Person | Role | Permissions |
| --- | --- | --- |
| Writer | `user` | Playground |
| Engineer | `claude_code_user` | Playground and Claude Code |
| Backend developer | `developer` | Playground and managing API keys |
| Accountant | `billing` | Playground and managing billing |
| CTO | `admin` | All of these permissions, plus managing users |

Every role includes the Playground. Only `admin` manages users. Members and roles can be managed programmatically through the Admin API under `https://api.anthropic.com/v1/organizations/*`.